**What does a wait call look like in the response, and does the API time it out for me?**

It looks like a call to any tool your application runs. When Claude uses the wait tool, which waits on async tool results in the Claude API for models that support async tools, the response has `stop_reason` set to `tool_use` and contains a block like this:

```json
{ "type": "tool_use", "id": "toolu_02", "name": "wait", "input": { "timeout_seconds": 120 } }
```

The `timeout_seconds` input may be absent, so treat it as optional. When present, it's Claude's limit for this single wait. The API takes no action on the value, which leaves the timing to your application.